**Q: Big diff from an unsupervised Claude Code run. What order should I read it in?**

Planned files first, everything else second. Open the changes with `git diff` and read the files that were part of the plan for the task. Once you've been through those, look for any change that falls outside the plan.

The second pass is where you catch the file that the run touched and you didn't expect it to touch. Claude's summary of the run can read perfectly fine and still not tell you about that file, so the diff is the place to find it. Before this manual read, run `/code-review` in Claude Code, which walks the changes and flags issues.